**Q: My Confluence page update comes back 409. I'm sending the same version number I just read from the page. What's wrong?**

The version number is the problem, because it has to be incremented. When you update a page with `PUT /api/v2/pages/{id}` in the Confluence Cloud v2 API, `version.number` must be the version you read plus 1, and failing to increment it returns a `409`. The `confluence-api` skill reference in Anthropic's `claude-tag-plugins` repository shows the body fields as:

```
{"id","status","title","spaceId","parentId","body":{...},"version":{"number":<version you read + 1>,"message"}}
```

If the page you read was at version 7, send 8 as `version.number`. The `version` object also carries a `message` field.